Tomás works the late shift at an online furniture shop. A customer has written in for the fourth time about a wobbly table, and Tomás needs to know what earlier colleagues promised before he answers. He would also like a starting draft, though he wants the last word on anything that goes out.

Zapier for Customer Support, a plugin in the Claude marketplace, covers those steps. It finds tickets in the support queue and reads their history, so the earlier exchanges are available before a reply is written. It then drafts replies for agent approval: the draft goes to a support agent such as Tomás to approve. The plugin does this in Zendesk, Freshdesk, Help Scout, Intercom and Front, working through Zapier.